`next.called` tells a Claude Code policy mod's `.catch` handler whether the `plugin.register` check had already called `next` before it threw. The fail-closed handler reads it in its last two lines, which apply to user mods:

```javascript
if (e.provides && !next.called) return next({ ...e, provides: { ...e.provides, modules: [] } })
return { refuse: 'Acme policy check failed, so this mod was not loaded' }
```

If `next.called` is true, the first line is skipped and the handler returns `refuse` with a reason. On v2.1.326 or later, a `{ refuse }` result keeps the whole plugin out, including its MCP servers and the hooks in its `hooks/hooks.json`.